`ValueError` is what the Python `anthropic` SDK v2 for the Claude API raises when two or more of `api_key`, `auth_token`, `credentials`, `config` and `profile` appear in the constructor or in one `copy()` or `with_options()` call. Arguments set to `None` aren't counted. In v1 the exception was `TypeError`, limited to pairs among `credentials`, `config` and `profile`. Platform clients follow their own rules: `AnthropicAWS` accepts `auth_token` beside `api_key` and sends the key.

```python
client = Anthropic(api_key=key, auth_token=token)  # raises ValueError in v2
```